**Q: My instinct when our agent misbehaves is to add a sentence to the system prompt. A colleague says the single-agent-loop-kit tells you to lean the other way. Is she right?**

She is. In its upkeep step, Anthropic's single-agent-loop-kit gives the rule for trimming a system prompt in three words: "Delete by default." Its reasoning is that one more sentence in the system prompt is rarely what fixes behaviour that is off. The usual fix, according to the kit, is a clearer skill or a better tool result. So when the agent does something wrong, look first at the skills and the tool results before adding to the prompt.